The rules referee in a tabletop-gaming app runs on a Claude 4.6 model with extended thinking (`thinking.type: "enabled"`). Its developer read that a call priming the rulebook prompt should mirror live requests, cloned one exactly, asked for zero output, and got an error back.

The priming call is a Claude API prompt cache pre-warm, sent with `max_tokens: 0`. Mirroring is normally right, since thinking and effort settings are rendered into the cached prompt. Extended thinking is the case that cannot be mirrored: `max_tokens: 0` together with `thinking.type: "enabled"` is an `invalid_request_error`. This affects Claude 4.6 and earlier models and Claude Mythos Preview, the only ones that accept extended thinking.

The developer can send the pre-warm without that setting, knowing it is no longer a match. Whether it still helps depends on where the model renders the thinking configuration, so `cache_read_input_tokens` on the first real request is the test.